**Q: What do people use Twinkle Hub for?**

The Twinkle Hub listing in the Claude marketplace names five typical uses:

- legal and regulatory research
- policy analysis
- tracking what an elected representative has said and proposed
- procurement and property research
- fact-checking

These uses draw on government and parliamentary open data from seven jurisdictions. Someone doing procurement and property research in Taiwan, for instance, can query tenders and awards since 2015 and the real-estate transaction, pre-sale and rental registries.